`slack_workspace` and `slack_channel` objects in the Claude Tag API share one top-level shape: `type`, `id`, `slack`, `settings`, `sources`, `created_at`, and `updated_at`. The API is a beta for Claude Enterprise organizations and manages Claude as a Slack teammate. Inside each object, `settings` and `sources` have matching keys: `enabled`, `instructions`, `model`, `environment_id`, `guest_policy`, and `reply_mode`.